# An escape-room designer pads every prompt with pleas

The owner of an escape-room business has a Rust tool that asks Claude to test whether a chain of puzzles can be solved. Every prompt ends with a pasted line begging Claude to think it through and try hard, and she would prefer real settings.

The Claude API has request parameters for thinking and for effort, and the Anthropic Rust SDK (beta) exposes both on the `MessageCreateParams` builder. Adaptive thinking is a direct method, `.thinking(ThinkingConfigAdaptive::new())`. Effort sits one level down: it is set on an `OutputConfig`, which is then passed to `.output_config()`.

```rust
let params = MessageCreateParams::builder()
    .model(Model::ClaudeOpus5_6)
    .max_tokens(1024)
    .messages([MessageParam::user("Can players open the safe with these clues?")])
    .thinking(ThinkingConfigAdaptive::new())
    .output_config(OutputConfig::new().effort(EffortLevel::High))
    .build();
```

Thinking content in the reply is read by matching `ContentBlock::Thinking` in `message.content`.